Priyanka runs platform operations for a logistics startup. A pilot project has ended, and she wants her cleanup script to retire the workspace that the pilot team used in the company's Claude organization. So far the script only prints a reminder for someone to handle it later.

The call she needs is Archive Workspace, part of the Claude API's beta organization API. It is a POST request to `/v1/organizations/workspaces/{workspace_id}/archive`, with the pilot workspace's ID in place of `{workspace_id}`. The method is POST and the path ends in `/archive`. Against the Claude API directly, the full URL looks like this:

```
POST https://api.anthropic.com/v1/organizations/workspaces/$WORKSPACE_ID/archive
```

Priyanka replaces the reminder line with this request. When it succeeds, the Claude API answers with HTTP 200 and a `BetaWorkspace` object describing the archived workspace.